New volunteers keep joining the open-source mapping project that Samuel coordinates, and each fresh clone of the repository needs preparation before work starts. The repository also needs occasional upkeep. Samuel wanted a place in Claude Code to attach that kind of work and a way to set it off from the command line.

Claude Code 2.1.10 added a new hook event named `Setup`, intended for repository setup and maintenance operations. It can be triggered through any of three CLI flags:

```bash
claude --init
claude --init-only
claude --maintenance
```

With 2.1.10, Samuel had one event, `Setup`, to which the project's setup and maintenance work could be tied, and volunteers could trigger it by starting Claude Code with `--init`, `--init-only` or `--maintenance`.